**Does a move from Claude Opus 4.8 require new prompts?**

Existing Claude Opus 4.8 prompts do not have to be rewritten before they give good results on the newer Opus model, Claude Opus 5, which handles them well as they stand. A team with a working prompt library can therefore start from what it has. The model it is moving to is intended for enterprise work and complex agentic coding, and it is especially capable on agentic tasks with a long horizon.